**Scan codebase** is a job in the `/claude-security` menu of the Claude Security plugin for Claude Code. After you pick it, the plugin reads your repository and offers either the whole repository or a focused area. Answer "I don't know" and it chooses a sensible default for your repository's size. Nothing runs until you confirm. Expect that a scan may take a while and may use a significant number of tokens, and leave Claude Code open until it completes.